At a logistics startup, Jonas looks after the company's Claude Console organization. A colleague wants a nightly job, running under a service account, that reads messages Anthropic flagged for review, and she asks Jonas what credential the job should carry.

The job will call Get Review Item, the beta Compliance API endpoint `GET /v1/compliance/review/items/{item_id}`. In a Claude Console organization, that endpoint is called with an OAuth token, and two conditions apply together. The token must have the `flagged_messages:read` scope, and the user or service account behind the token must have the Admin role.

Jonas therefore checks both things: that the service account holds the Admin role, and that its token carries `flagged_messages:read`. A token with the right scope whose user or service account lacks the Admin role doesn't meet the requirement.